Pods in an on-premise or self-managed cluster can authenticate to the Claude API with their projected service-account tokens, and EKS pods on AWS can do likewise. On AKS, the identity comes from Entra Workload ID. Where workload identity takes the form of SPIFFE JWT-SVIDs, the issuer may be Idira Secure Workload Access, SPIRE, or another conformant one. The feature that trades these JWTs for short-lived Anthropic access tokens is Workload Identity Federation.